**Letting groups alone decide a member's access**

An admin on a Claude Enterprise plan may want a person's feature access to come purely from group membership, with nothing granted up front. The User, Admin, and Owner roles can't do this, because built-in permissions come with them. The role that starts from zero is Custom. Once a member has it, whatever custom roles are attached to that member's groups define everything the member can do.